**How far to trust Purview labels in the Claude Compliance API**

*Q: Experienced with Purview, less so with Claude's feed. Is `purview_sensitivity_labels` authoritative for a file's classification? And does our customer-managed key cover those values?*

The answer is no on both counts. On the `claude_file_uploaded` activity from the Claude Compliance API (`GET /v1/compliance/activities`), `purview_sensitivity_labels` reports the Microsoft Purview sensitivity labels a file had when it was uploaded. Those values come from unsigned text inside the file itself. Use them as a signal to alert on; they are not proof of how the file is classified.

As for encryption, the label values are not encrypted with the organization's customer-managed key, if the organization has one.